**What developers need before Claude Code can use an organization's provider**

Developers need their own route into the model provider before an Enterprise Admin Console connection works for them in Claude Code. Cloud credentials are that route for most cloud provider connections. Two cases differ. Where the connection is a gateway or an Amazon Bedrock proxy using Identity provider sign-in (OIDC), every developer has to be able to sign in there. Where it uses in-app Google, Workforce Identity, or Entra ID sign-in, the admin has to prepare it. Admins arrange this separately because the organization sign-in from Claude Code only points requests at a destination and supplies no provider access.